A base price of $8 / $40 per MTok (million tokens, input then output) and a default effort of `high` on the Claude API identify one model in Anthropic's current lineup. It also has reliable knowledge through Jun 2026, 1M tokens of context, up to 128K tokens of synchronous output, and adaptive thinking that stays always on, with the model choosing how much to think. That model is Claude Fable 5.2.